Sending Claude a prompt that lives on a Model Context Protocol (MCP) server takes two steps in the Anthropic TypeScript SDK. First, fetch it by name with `getPrompt` on a connected MCP client, which yields `messages`. Second, convert those messages for the beta Messages call with `mcpMessages`, imported from `@anthropic-ai/sdk/helpers/beta/mcp`.

```typescript
const anthropic = new Anthropic();

const { messages } = await mcpClient.getPrompt({ name: "my-prompt" });
const response = await anthropic.beta.messages.create({
  model: "claude-opus-5-6",
  max_tokens: 1024,
  messages: mcpMessages(messages)
});
console.log(response.content);
```